Say your store has no activity at all for a control, yet the Compliance API's Security posture endpoint shows an attestation for it: a row 10 mismatch in the daily check. You need a point from which to read the Activity Feed again (inclusive), a start for the 15-day count, and a value that keys the stand-in placeholder alongside the control. All three come from the attestation's `attested_at`. Only the re-read point shifts when earlier activities exist for that control, moving to your newest stored activity.